A QA engineer wants each row in his agent's note history to link back to the session that caused it. His parser treats the author field as a plain string and throws a type error.

In the example response of the Claude API's beta Retrieve a Memory Version endpoint, the author is an object. A memory version records one change to a memory and who made it, and both `created_by` and `redacted_by` appear as actor objects with the same shape:

```json
{
  "session_id": "x",
  "type": "session_actor"
}
```

The `type` in the example is `"session_actor"`, and `session_id` holds the session's ID. He should parse each field as an object and read `session_id` from `created_by` for the change, or from `redacted_by` for the redaction.